**Q: Reviewing a pull request that piles `strict`, `defer_loading`, `cache_control` and `allowed_callers` onto one custom Claude API tool. Is stacking them legal?**

Stacking optional tool properties is generally fine, but check for two forbidden pairs.

First, a tool with `defer_loading: true`, which loads on demand through tool search, can't also carry `cache_control`, the prompt-cache breakpoint. Move the breakpoint to a tool that isn't deferred.

Second, a user-defined tool with `strict: true`, which makes names and inputs follow your definition, can't list a code execution caller such as `"code_execution_20260120"` or `"code_execution_20260521"` in `allowed_callers`. Either drop `strict` or keep the callers to `["direct"]`.

Outside those two cases, the properties combine, so `strict: true` with `defer_loading: true` on a custom tool is allowed.